**I normally open CSVs with `open("data.csv")`. Same thing when feeding one to Claude Managed Agents from Python?**

Add the mode `"rb"` so the file is opened as binary, and pass the handle to the beta upload call. The returned object's `id` then goes into the session's `resources` list, together with the path at which to mount the file:

```python
with open("data.csv", "rb") as f:
    file = client.beta.files.upload(file=f)

session = client.beta.sessions.create(
    agent=agent.id,
    environment_id=environment.id,
    async_tools={"type": "enabled"},
    resources=[{"type": "file", "file_id": file.id, "mount_path": "/data.csv"}],
)
```

Mounting happens as part of `client.beta.sessions.create`, so the upload comes first. The agent and the environment referenced here must also exist already.